**LLM gateway path (Claude for M365)**

The LLM gateway path is one of four third-party connection paths for Claude's Office add-ins. On this path, requests from the add-in route through the organization's gateway and on to the provider that the organization has chosen. LiteLLM, Portkey, and Kong are examples of such gateways, and others exist. The arrangement matches the pattern used by Claude Code. Setting it up takes two things from the organization's IT team: a gateway URL and an API token.